The setup skill in Salesforce in Claude runs the first time a user opens the plugin. It learns the user's role and book of business, then personalizes the plugin's skills to that person. Salesforce in Claude is Salesforce's plugin for bringing Salesforce data and workflows into Claude, available in beta on all paid plans for organizations that Salesforce approves through its beta sign-up.